Fatima's forecast for a long-established food producer stops at its final year, but the company will keep operating. She needs one number for everything after that point.

That number is the terminal value. The initiating-coverage skill's valuation reference, in Anthropic's financial-services repository, offers the perpetuity growth method for a company that has reached stable, mature growth, as Fatima's has:

```
Terminal Value = FCF(final year) × (1 + g) / (WACC - g)
```

FCF is free cash flow, WACC is the weighted average cost of capital, and g is the perpetual growth rate. According to the reference, g is typically 2-3% and should not exceed GDP growth; it counts a higher terminal growth rate than long-term GDP growth as unrealistic. Fatima picks g within that limit and later discounts the terminal value to the present.